**What the support message should contain**

A ferry operator's hourly worker copies transcripts of sessions that developers run on their laptops. Since yesterday, every Compliance API call for these local sessions has returned 404 `Local sessions are not available.`, including `GET /v1/compliance/apps/sessions/local`. The on-call engineer wonders whether to purge the 300 waiting IDs and whom to tell.

The IDs should stay queued. The message reports that the local session endpoints are unavailable to the parent organization, which says nothing about any individual session and can be temporary. The worker should retry on its next scheduled run.

If the response persists, the engineer should contact the company's Anthropic representative and include the `request-id` response header from a failing call, so the worker needs to log that header. Rotating keys or editing scopes and settings has no effect on this response.